Amara edits notebooks between hospital shifts as a hobby, and she tends to forget about tidying her code until someone else points it out. She would like formatting and structural checks to happen on their own whenever she saves work to Git.

The Claude Cookbooks repository (anthropics/claude-cookbooks) handles this with pre-commit hooks, which are checks that run automatically before each commit. Its CONTRIBUTING.md has contributors install them during setup:

```bash
uv run pre-commit install
# Or: pre-commit install
```

Once installed, the hooks do two jobs to ensure code quality. They format code with ruff, a fast Python linter and formatter, and they validate notebook structure. If a hook fails, Amara fixes the issues and tries the commit again.